A trainee reviewing a draft on a covered chemicals company is puzzled. He expected complete financial statements, yet the report has only a couple of compact tables. Has something been dropped by mistake?

Nothing is missing if the draft follows the earnings-analysis skill, part of the earnings-reviewer agent plugin in Anthropic's GitHub repository anthropics/financial-services. The skill limits an earnings update, its report on one quarter's results, to 1-3 tables, and these are summary only, not comprehensive. It excludes a full P&L (profit and loss statement), a full cash flow statement and a full balance sheet, and keeps just the key metrics. The skill also tells Claude to assume that the reader has already seen the initiation report, the report that a company needs before it counts as covered. The trainee should therefore check the draft for one to three tables of key metrics.